Test at small sizes before people start signing up with Claude from your connector. A person going through this beta flow may be on a phone, or may be looking at a browser window with little space. Everything your authorization server displays along the way has to remain usable there: the login page, any sign-up steps for a new account, and the permission screen, where the person allows an OAuth client such as Claude to access their account.